An infrastructure lead has to explain to a new hire how agent jobs end up on the team's own servers. She learned the design from an older copy of Anthropic's example code, which has since changed repositories, and she worries that her explanation is out of date.

Her explanation still holds. In the self-hosted sandboxes examples for Claude Managed Agents, Anthropic's hosted runtime for stateful, tool-using agents, a self-hosted environment is a work queue. The user's own compute claims sessions from that queue. A session is a run of an agent that persists files, tool state and conversation across turns.

This shape stayed the same when the examples moved from the anthropics/claude-cookbooks repository to anthropics/claude-quickstarts. The move changed other details, such as two directory names and the minimum SDK version, but the queue-and-claim design carried over unchanged.